**A sample of per-turn thinking: 99 tokens, then 148**

How much thinking does a small tool-using agent do per question? One data point comes from a shop-stock agent on the Claude API. Deciding whether MUG-7 would sell out before a reorder took 99 thinking tokens within 595 output tokens. The follow-up on MUG-9 and a shared order took 148 within 733. Thinking was well under half of the output in both turns. These counts were recorded in one run on Claude Opus 5.5.